Editing conversation history ahead of a replayed thinking block is checked by the Claude API regardless of account on four models. This verification is the preserved-thinking prefix check. Two of the four are Claude Fable 5.2 and Claude Mythos 5.2. The other two, for which every-account enforcement is stated without direct observation so far, are Claude Opus 5.6 and Claude Sonnet 5.6.